**Silencing one noisy signal for a single project**

Amara's team runs a scratch repository for throwaway experiments, and its Claude Code events clutter the dashboard she uses for real projects. She would like that one repository to stop sending them.

Claude Code ignores OpenTelemetry exporter variables in a repository's settings, with one allowance: a repository can turn a signal off. It does so by setting the signal's exporter selector, the variable that picks the exporter, to `none`. For events, Amara adds this to the repository's `.claude/settings.json`:

```json
{
  "env": {
    "OTEL_LOGS_EXPORTER": "none"
  }
}
```

The setting doesn't take effect if the same variable is set in managed settings, in a `--settings` file, or in the environment that Claude Code is started from. If a teammate exports `OTEL_LOGS_EXPORTER=otlp` in the shell before running `claude`, the repository's `none` doesn't turn those events off.